At its first release, context editing supported the clearing of older tool results and tool calls. Context editing is the Claude API feature that provides strategies for managing conversation context automatically, and Anthropic launched it in beta on September 29, 2025. The clearing applied when a conversation was approaching token limits. Thinking block clearing was not part of that initial release and was added on October 28, 2025.